**Whole-set scoring**

Whole-set scoring runs every eval case in every hill-climbing round, with nothing held out. It suits a Claude app's eval when the set is small or when a cross-case metric would fragment inside a slice. Noise is reduced through reps, meaning repeated runs of each prompt, and the analyzer that proposes changes reads a few targeted failure transcripts in place of a fixed slice. Scores are directional: usable for iterating, unfit for publishing. A gain that holds across reps is still real signal.